**Reference card: Java names for GitHub repository resources in Claude Managed Agents**

A *session resource* is something mounted on a Managed Agents session, and a GitHub repository is mounted this way so that the session can work with its files. The entries below cover the beta classes and methods of the Anthropic Java SDK that create, read and change such a resource.

**`BetaManagedAgentsGitHubRepositoryResourceParams`** describes one repository.

```java
import com.anthropic.models.beta.sessions.BetaManagedAgentsGitHubRepositoryResourceParams;

var repo = BetaManagedAgentsGitHubRepositoryResourceParams.builder()
    .url("https://github.com/org/repo")
    .mountPath("/workspace/repo")
    .authorizationToken("ghp_your_github_token")
    .build();
```

**`.addResource(...)`** is the method on `SessionCreateParams.builder()` that performs the mount. An object like `repo` above can be passed to it directly.

**`SessionCreateParams.Resource.ofGitHubRepository(...)`** is a wrapper used when a list of repositories is built for a single session. Each params object in the list goes through it.

**`client.beta().sessions().resources().list(session.id())`** reports what a session has mounted, with the entries found under `.data()` on the result.

**`.asGitHubRepository()`** treats one listed entry as a GitHub repository, which makes its `.id()` available, as in `listed.data().get(0).asGitHubRepository().id()`, where `listed` is the result of the list call.

**`ResourceUpdateParams`**, imported as `com.anthropic.models.beta.sessions.resources.ResourceUpdateParams`, is the second argument of `client.beta().sessions().resources().update(...)`. Its builder takes `.sessionId(...)` and the replacement `.authorizationToken(...)`. The ID of the resource being changed does not go in this object, because it is supplied as the first argument of `update`.